Two systems need hooking up to the agent that Aisha is building for a furniture retailer. One is Slack. The other is a stock-lookup service that answers only on the company's internal network. She wonders whether both should be wired the same way.

They should not, and Claude Managed Agents has a rule of thumb for the choice. If a service is reachable over the public internet with a bearer token, an MCP toolset will work. That is a toolset pointing the agent at an external Model Context Protocol server, which the agent calls directly while Anthropic proxies the traffic. If a service is reachable only from inside your own network, use a custom tool instead, where calls round-trip through your application.

Aisha therefore connects Slack with an MCP toolset and exposes the stock lookup as a custom tool.